**Q: My coding tool generates long files with Claude and users get bored waiting. Is there a faster option, and does it mean a dumber model?**

Claude Platform has a feature for this called fast mode. On supported models, such as Claude Opus 5.5, it produces up to 2.5x more output tokens per second than standard speed. You pay for that with premium pricing.

It is not a smaller or weaker model. Fast mode serves the same model you already call, using a faster inference configuration, so intelligence and capabilities stay as they are at standard speed. The trade is money for generation speed, not quality for speed. Treat 2.5x as a ceiling ("up to") rather than a fixed multiplier on every request.